Progressive disclosure is the way agents load Agent Skills: they pull in more detail only as a task calls for it. It has three levels. Metadata comes first, meaning the `name` and `description` fields, loaded at startup for all skills. Instructions come second, meaning the full `SKILL.md` body, loaded when the skill is activated. Resources come third, meaning files such as those in `scripts/`, `references/` or `assets/`, loaded only when required. Authors should structure skills to take advantage of this order.